**Post-incident review: members were served a build the pipeline never promoted**

*Context.* A Claude Enterprise organization publishes an organization-owned plugin from CI through the Plugins API. The plugin is pinned, meaning uploads are stored without being served until someone promotes them.

*What happened.* An administrator saved a new version of the plugin in claude.ai, and it became the served version. The team had assumed the pin blocked every change. It does not: a pin always holds back the pipeline's own uploads, but a version an administrator saves in claude.ai is not always held back.

*Contributing factors.*

1. Runs that promoted nothing skipped the final request. Every run should finish by setting the served version, even when the desired version is already served, because each successful request sets the pin through the API again and cancels any wait.
2. The fallback logic copied the ID from the plugin's `served_version_id`. That field can name a version saved in claude.ai, so the pipeline needs its own record of each version ID it sets.
3. The nightly security job looked only at the plugin object, whose `reach` and `content_scan` describe the served version.

*Recovery.* The team rolled back with the same call used for promotion, supplying an earlier version's ID in place of a new one:

```http
POST /v1/organizations/plugins/{plugin_id}

{"served_version_id": "<the earlier version's ID>"}
```

*Follow-up actions.* The pipeline now stores each ID it sets and sends this request on every run. The security job lists a plugin's versions whenever `latest_version_id` differs from `served_version_id`. Along with the served version of a flagged plugin, it downloads any unserved version that meets a flagging test, from `GET /v1/organizations/plugins/{plugin_id}/versions/{version}/content` with that version's ID.